**`webhook-signature` on an Inference hooks request has a space in the middle. Malformed, or do all the parts need to match?**

Neither. With Inference hooks for Claude Enterprise organizations, that header holds one or more values separated by spaces, each shaped `v1,<base64>` in the standard base64 alphabet. Split it, and accept the request when any single value equals the signature that your AI security server computed. The comparison must be constant-time. In Python, where `signatures` is the header string and `expected` is your computed `v1,` value as bytes:

```python
return any(
    hmac.compare_digest(expected, candidate.encode())
    for candidate in signatures.split()
)
```

Encode each candidate as shown, because `hmac.compare_digest` raises when it is given a `str` containing non-ASCII characters.